MCP connects Claude Code to external services and tools, and it is the extension to use for external data or actions. Through MCP, Claude can do things such as query your database, post to Slack, or control a browser. A clear trigger for setting it up is finding yourself repeatedly copying data out of a browser tab that Claude can't see; that system should be connected as an MCP server.